Linking the Zoom Video SDK for Windows library takes two project settings: `$(SolutionDir)SDK\lib` has to be listed under Additional Library Directories, and `sdk.lib` has to be listed under Additional Dependencies. The Build Errors Guide of the Zoom plugin, in Anthropic's knowledge-work-plugins repository, names an unlinked SDK library as the cause, and those two entries as the cure, for the following message:

```
error LNK2019: unresolved external symbol "CreateZoomVideoSDKObj"
```